**Code review question: my teammate wrote a retention period into our README for one Claude API feature by copying it from another. Safe?**

No, check the page of the feature that you're actually using. Claude APIs and features have different storage needs, so Anthropic documents retention feature by feature. Each feature's documentation page says what data that feature holds, and it gives the retention duration where a specific time to live (TTL) applies. A TTL is the period after which stored data is purged.

A duration appears only where a specific TTL applies, so some feature pages may describe what is held without giving a number. In that case, don't borrow a figure from a different feature.